**Edits that wipe out every version of a Terraform-managed skill**

Most skill edits add a version, but two of them destroy the existing ones. With the Anthropic Terraform provider, a new `name` in the `SKILL.md` frontmatter or a new `display_name` replaces the whole `anthropic_skill`, and all of its versions are deleted with it. A safeguard that is on by default stops the provider from replacing the resource, so a deliberate rename starts by turning it off. That safeguard is the `deletion_protection` argument.